**A latency search with no final re-run**

The final re-run of a measured latency search is a fresh pass that produces the reported numbers after speed changes to a Claude API workload have been weighed on an eval. If the budget can't reach it, that is said at the start. The report then gives directions with rough sizes: it marks which findings are solid, which are hints, and what it would cost to settle each one.